A consultant is preparing a slide for a client who wants a real example of an AI model handling long, messy security output, and he needs the headline points. Anthropic's case study on Stairwell, a cybersecurity company building on the Claude Platform, lists three. First, Stairwell processes security data running to 40,000+ characters with Claude. Second, it analyzes complex security data with minimal prompt engineering, meaning little work goes into crafting the instructions. Third, it converts technical security findings into clear, actionable insights that teams of every experience level can use. The consultant should attribute these points to the case study, since they describe Stairwell's own use of Claude.